Tiny room labels on floor plans matter to an office-space planning tool. Its developer has switched to Claude Opus 5.6 and spends an afternoon hunting for a header or flag that turns on sharper image reading.

No such switch is needed. Claude models belong to one of two resolution tiers, each defined by a longest-edge limit and a cap on visual tokens (28×28-pixel patches of the image):

| Tier | Models | Max long edge | Max visual tokens |
| --- | --- | --- | --- |
| High-resolution | Claude 4.7 and later models | 2,576 px | 4,784 |
| Standard | All other models | 1,568 px | 1,568 |

Claude Opus 5.6 is on the high-resolution tier, where support is automatic, with no beta header and no client-side opt-in. Claude Haiku 4.5 is on the standard tier. An image above either limit of its tier is downscaled by default, so plans should be sized or cropped to fit.